**Final check after removing a Claude Enterprise MCP tunnel from our cluster shows junk from an install attempt that failed months ago. One-liner to purge it?**

If what remains is a failed setup Job or its pods, this removes the Job together with its service account, role, role binding and network policy objects:

```bash
kubectl delete job,sa,role,rolebinding,netpol -n mcp-tunnel \
  --field-selector metadata.name=mcp-tunnel-setup
```

Substitute your install name for `mcp-tunnel` if the install uses another one.

Under Argo CD, an object may stay even after that. In that case, remove the `argocd.argoproj.io/hook-finalizer` finalizer from the object; `kubectl edit` is one way to do it.